Anthropic's verification programs are the route to Claude Mythos 5. More than one program exists, and an organization applies to whichever covers its use case. The Cyber Verification Program is one example. Verification applies to the organization, and it is a firm condition: Claude Mythos 5 (`claude-mythos-5` on the Claude API) is available only to organizations that have been verified through one of these programs.